Hiding tools isn't enough for Yuki, an infrastructure administrator. She wants Anthropic's built-in session server not to connect in the first place to the sessions in her Claude Code self-hosted environment (public beta on Team and Enterprise plans).

That server is Claude Code Remote, the MCP (Model Context Protocol) server that Anthropic's control plane attaches to cloud sessions for scheduled tasks, steering other sessions, attaching repositories and following pull requests. Rules under `permissions.deny` remove its tools. To block the connection itself, Yuki uses `deniedMcpServers` instead and adds one `serverName` entry for each name the server may be registered under. These entries leave off the `mcp__` prefix that deny rules use:

- `Claude_Code_Remote`
- `claude-code-remote`
- `bf7c680d-5fdc-5ef4-b4a0-abadb619bf0a`

All three are needed because the name depends on how the session was created.